A business development lead is comparing tools and wants an exact list of what she would get if she added her outreach platform to Claude. The XO Medtech plugin in the Claude marketplace ships with five skills, each one set up for a particular job in an XO Medtech campaign:

- `campaign-health-check`
- `daily-outreach-todo`
- `draft-in-my-voice`
- `plan-outreach-sequence`
- `push-approved-to-crm`

The names map onto the work the listing describes: checking how campaigns are doing, going through today's to-do list, writing in the user's saved voice, planning first outreach, and sending approved contacts to a connected CRM. Alongside these five skills, the plugin includes the Xo connector.